**We already run Postgres and would rather not add a graph database. What tables would a Claude-extracted knowledge graph need?**

Three tables cover the schema of the Claude Cookbook knowledge graph pipeline:

```
entities(id, name, type, summary)
relations(source_id, target_id, predicate)
aliases(entity_id, alias)
```

`entities` holds the nodes, each with a name, a type and a summary. `relations` holds the edges, linking a source entity to a target entity with a predicate such as "walked on". `aliases` records the alternative names that belong to an entity. Postgres becomes worthwhile once the graph exceeds a few hundred thousand edges, up to which in-memory NetworkX is fine. Moving changes only the persistence layer; the extraction and resolution code stays as it is.